For someone who wants to set up, adjust and pull reports on Microsoft Ads (Bing Ads) while working in Claude, the Claude marketplace lists a plugin built for that purpose. It appears in the Marketing and APIs categories, and its maker is Markifact. The plugin's name is Microsoft Ads by Markifact.